Using fine-grained tool streaming, the Claude API's unbuffered delivery of tool input, puts three duties on the client. It should accumulate the input fragments, guard the JSON parse of the result, and have a way to return unparseable input to Claude. Two causes make this necessary. The API sends the input without validating it, so the JSON can be partial or invalid. Separately, a response whose stop reason is `max_tokens` can end in the middle of a parameter.